**Q: We've grown to several teams, and we now have a pile of Claude API keys plus other secrets. What do larger organizations use to keep track of them?**

A Key Management System (KMS), which is a centralized solution for storing, accessing and managing secret keys, Claude API keys included. It becomes useful as an organization scales and handling credentials securely gets harder. The benefits are:

- **Centralized security:** all secrets live in one secure, encrypted location.
- **Access control:** fine-grained rules determine who can view or use specific keys.
- **Audit trails:** every access and change to your secrets is tracked.
- **Key rotation:** keys are easy to rotate on a regular basis.
- **Integration:** many KMS solutions, though not necessarily all, work with popular cloud platforms and development tools.